**Q: I've got a sales table with a huge number of rows. I thought the only way for Claude to analyze it was to put every row in the message. Is there another way?**

There is. With code execution on the Claude API, the model can query a file inside a sandbox, an isolated environment where it runs code. For tabular data such as your sales table, Claude can pull out what the question calls for without the whole table sitting in the prompt. That reduces input tokens, and every uncached input token adds to time to first token on each call that sends it.

The approach can add a call, or add tokens elsewhere, so the total wait is not certain to fall. Compare both versions on your eval before switching.